**Teammate context in Claude Code agent teams**

A teammate is a Claude Code instance that the lead session spawns in an agent team, an experimental feature enabled with `CLAUDE_CODE_EXPERIMENTAL_AGENT_TEAMS=1`. Every teammate has its own context window. At spawn, it loads the same project context as a regular session: CLAUDE.md, MCP servers, and skills. It also receives the spawn prompt from the lead. The lead's conversation history does not carry over to it.